**Q: New to Claude Code. Where do I say "these tool uses are fine, check with me on those, and never do these"?**

Those three lists belong to the `permissions` setting in Claude Code's settings files. Put tool uses that you want approved without a prompt in `permissions.allow`. Put the ones that should prompt you first in `permissions.ask`, and the ones to block in `permissions.deny`. The same setting also holds `permissions.defaultMode`, which sets the default permission mode for new sessions.

All four keys can go in any settings file: your user file at `~/.claude/settings.json`, the project file at `.claude/settings.json`, the local file at `.claude/settings.local.json`, or the managed settings that your organization deploys.